Sofia keeps a help-desk cheat sheet of Claude Code errors. A ticket quotes `Connection closed mid-response`, another quotes `Response stalled mid-stream`, and neither matches her list.

Both are older wordings of Claude Code's incomplete-response notice, shown when a streaming response fails partway. The text changed in v2.1.227:

| Before v2.1.227 | From v2.1.227 |
| :- | :- |
| `Connection closed mid-response` | `Connection lost mid-response` |
| `Response stalled mid-stream` | `The response stopped arriving` |

The first pair means the connection dropped, or a proxy or gateway ended the response body cleanly before the response finished. The second means the connection stayed open but stopped delivering data, so the streaming idle watchdog aborted it. Sofia can file each old phrase under its new one and tell interactive users to reply `continue`.